Oluwaseun writes server code for an online language school. The Android team tells him their meeting feature needs something from his side, and he wants to know what exactly the server is supposed to provide.

His piece is the backend signing service. In the architecture that the Zoom plugin (in Anthropic's knowledge-work-plugins repository) describes for Zoom Meeting SDK Android apps, this service handles issuing short-lived signatures or JWTs. It is the backend member of four layers, alongside the app UI, meeting orchestration and SDK facade layers.

One reason the guide gives for its split is that the SDK secret is kept server-side. In the guide's reference flow, the service appears as the Backend Signature API, placed between the App Meeting Service and the Zoom Meeting SDK, with token/role policy listed beneath it. Oluwaseun's job is therefore to build the service that issues those short-lived credentials.